The Member analytics toggle determines whether members of a Claude organization see the hourly view and usage breakdowns in Settings > Usage, the page where they check their own usage. It is a single setting that applies to the whole organization. The toggle is available to Enterprise organizations on usage-based billing; it doesn't appear for Team plan organizations or for seat-based Enterprise organizations.